A newsletter editor asks an AI model about a product announced last week and gets an outdated answer. His workaround is to rephrase the question three or four times, hoping that better wording will shake the right information loose. It doesn't.

The Claude Academy course "AI capabilities and limitations" covers this kind of problem as part of the property it calls Knowledge, meaning what the model actually knows. It teaches that two things shape that knowledge: the knowledge cutoff and uneven training coverage. A model knows what was in its training data, and it is weaker on recent, rare, niche or contested subjects. The course also teaches how to recognize when web search, retrieval or tool use is the fix. For the editor, last week's announcement points toward one of those remedies instead of another rewording.